Seeing `completed` as an attestation's value, you might be tempted to record a pass. That would present someone's statement about a security control as though a check had produced it. For this reason, when converting the Anthropic Compliance API Security posture activity `org_security_control_attestation_updated` to Open Cybersecurity Schema Framework (OCSF) 1.6.0, keep its `status` verbatim in `entity.data.status`. Do not translate it into a pass or fail value, and do not map it to `status_id`.